**Who sees a required checkbox, and how often**

Three conditions together add a step to turning on Enterprise Frontier Safeguards (EFS, a Claude Platform beta). The organization already has EFS access, it has a Legacy Zero Data Retention (ZDR) arrangement, and it has a Business Associate Agreement (BAA) with Anthropic. Such an organization faces the step every time it enables EFS for a workspace. The step is a required Claude Console checkbox about protected health information (PHI), and a workspace that handles PHI has to stay off EFS.